**The dimmed pane when two sessions are side by side**

With two sessions next to each other in Claude Desktop's Code tab, a dimmed pane is the one without focus, meaning the other pane was opened or clicked more recently. To swap what a pane displays, click inside it first and choose a session from the sidebar afterward. To remove the focused session from the arrangement, press **Ctrl+Alt+W** on Windows or **Cmd+Ctrl+W** on macOS. This two-pane arrangement is named split view.